**Quick one: Secret YAML plus `kubectl apply` for the Agent Proxy key, or `--from-literal`?**

Neither. Both methods expose the self-hosted Agent Proxy key, and the same warning covers any other private key that you store in a Kubernetes Secret. With its default behavior, `kubectl apply` copies the value into an annotation. The `--from-literal` option places the value on the command line. Instead, read the key in your own terminal at a prompt without echo, and pipe it into `kubectl create secret generic` with `--from-file=agent-proxy-key=/dev/stdin`, which creates a new Secret that holds only the key.